**Both creating and editing an agent are POSTs, so how do I tell which permission gets checked? And is there a separate one for versions? Claude Models on Google Cloud (Anthropic managed).**

Go by the path. A POST to the collection creates an agent, and a POST to an agent's ID updates it. Reading versions shares a Google Cloud IAM permission with reading the agent:

| Route | Permission |
| --- | --- |
| `POST /v1/agents` | `agents.create` |
| `POST /v1/agents/{agent_id}` | `agents.update` |
| `GET /v1/agents` | `agents.list` |
| `GET /v1/agents/{agent_id}` | `agents.get` |
| `GET /v1/agents/{agent_id}/versions` | `agents.get` |

The Viewer role, `roles/claude.viewer`, can call only the three GET routes. Either POST requires `roles/claude.user` or `roles/claude.admin`, as does archiving an agent, which needs `agents.archive`.